**Q: If Claude Code managed settings are applied by group, what about people outside those groups? And can I reset that part by API?**

There are default settings for everyone else. Claude Code managed settings apply either organization-wide or by group, with a group order, each group's own settings, and those defaults.

In the Claude Code Managed Settings API, which is in beta, an Enterprise Admin API key with `write:claude_code_managed_settings` can set, replace, and clear the defaults. It can also create, replace, and delete each group's settings, change the group order, and switch between organization-wide and by-group application. `read:claude_code_managed_settings` reads all of these. Both scopes act only on the organization you create the key in.